**Prompt caching and pass rate on tau2-bench retail**

Anthropic's prompt caching comparison on tau2-bench retail ran Claude Sonnet 5 at default effort three times with caching and three times without, on all 114 tasks. The pass rate was 79.2% uncached and 76.0% cached. That difference is under 4 tasks, while identical cached runs ranged from 85 to 93 of 114 across days. The accuracy change is therefore too small to measure at this sample size.